"I have the token back from our server. Do I connect to the call now?" asks Wen, a junior engineer working on an Android app for remote guitar lessons.

One step comes first. The Zoom plugin for Claude includes an Android Lifecycle Workflow page for the Zoom Video SDK, and the second step of its operational sequence is "Initialize SDK and register core listeners." Listeners are pieces of app code that are notified when events occur. This step sits after obtaining the token and before joining the session, so the core listeners are already registered when the app joins in step three.

Wen's order is therefore to request the token, initialize the SDK and register core listeners, and then join. The flowchart on the same page also shows a "Bind event listeners" stage, placed after "Join session" and before "Start local media".